# End customer ZDR applications on cloud platforms

Some companies that build on Claude let their customers, called end customers, apply directly to Anthropic for zero data retention (ZDR) on Covered Models. The company creates a user profile for each end customer, sends an enrollment link, and separates approved traffic from unapproved traffic. Serving Claude through a cloud platform adds requirements to this process.

The first concerns timing. An admin accepts the Platform Zero Data Retention terms in the Verification Portal, but a company on a cloud platform contacts its account team before that acceptance, because the team might need to set up access first. The user profiles and enrollment links don't move to the cloud platform. They are still created from an organization on the Claude API.

The second is account linking, which differs by platform. Claude Models on Google Cloud (Google managed) needs linked Google Cloud projects, and Amazon Bedrock needs linked AWS accounts. A company can't unlink either kind by itself. On Microsoft Foundry, the company asks its account team to link the Foundry organization.

The third is scope. On all three platforms, ZDR can cover an entire account, project, or subscription. For that reason, the company asks its account team how to send the traffic of approved end customers. Claude Models on Google Cloud (Google managed) carries a specific rule as well: ZDR stays off the project that serves end customers whom Anthropic hasn't approved.